On April 7, 2026, an Amazon Bedrock customer who wanted the Messages API could ask an Anthropic account executive for entry to a research preview offered in `us-east-1`. Requests kept the shape used by the first-party Claude API, and the infrastructure behind them was managed by AWS with zero operator access. Calls went to `/anthropic/v1/messages`, the endpoint named Claude in Amazon Bedrock (`bedrock-mantle`).